How many units should a small business order when an item needs restocking? One answer is to add the supplier's lead time to 60 days, multiply by the 28-day sales rate, and then deduct current stock and inbound units:

```
target    = (60 + lead_time_days) × sizing_velocity
order_qty = target − stock_on_hand − units_on_order
```

Here `sizing_velocity` is the 28-day rate, and a faster 7-day rate is never substituted for it. This is the reorder rule of the inventory-planner skill in Anthropic's small-business plugin, published in the anthropics/knowledge-work-plugins repository on GitHub.